Outbound TCP/UDP 7844 is the network path that cloudflared uses to reach the tunnel edge in an MCP tunnel stack on Claude Platform (research preview). cloudflared is the component that connects outward from your environment. A firewall that blocks this port is one of the common reasons a tunnel won't connect, alongside a `TUNNEL_TOKEN` that is missing, expired, or miscopied. The requirement names both TCP and UDP, so check the firewall rules for each protocol.